Hannah is on call for a platform team and wants a reminder before any certificate on their tunnel runs out. Her script reads dates from Terraform, but some of the date fields come back empty, and she needs to know what that means.

The Anthropic Terraform provider's `anthropic_beta_tunnel_certificates` data source gives each entry in `items` three timestamps, all RFC 3339 datetime strings:

- `created_at` is when the certificate was registered.
- `expires_at` is when the certificate expires, or `null` if it does not expire.
- `archived_at` is when the certificate was archived, and it is null if the certificate is still in the trusted set.

An empty `expires_at` therefore means there is no expiry for Hannah to be reminded of, and her script can skip that certificate. An empty `archived_at` means the certificate remains trusted. She parses the non-null values as RFC 3339.